**Questions and answers: how HumanLayer adopted Claude Code**

*How much did HumanLayer rely on Claude Code?*
While exploring alternative product ideas, the startup used Anthropic's agentic coding tool for its experiments from the time it launched. "We just wrote everything with Claude Code," Dexter Horthy of HumanLayer told Anthropic for an article dated November 17, 2025.

*Which release caught the team's attention?*
Horthy pointed to the Claude Agent SDK: "When the Claude Agent SDK launched with Opus 4 and Sonnet 4, enabling headless agent execution, we knew this was going to be a big deal."

*What persuaded Horthy to go all in?*
It was an all-day pairing session with Vaibhav from BoundaryML (Y Combinator W23). Vaibhav began as a skeptic, Horthy recalled, and was sold after the two spent 7 hours shipping what would normally be 1-2 weeks of work. Horthy realized the workflow could work for other teams and other codebases.

*How does that relate to the article's broader argument?*
Anthropic argued that tools like Claude Code compress development cycles from weeks to hours, let founders ship directly from the terminal, and allow even non-technical founders to compete with established players from day one. HumanLayer was one of the startups it offered as a demonstration.

*What problem appears after an engineer masters the tool?*
HumanLayer found that the challenge turns organizational. With several people shipping AI-written code, Horthy said, a team faces "a communication, collaboration, tooling, and management problem" and has to rewire everything about how it builds software.